**Getting an emergency fix into a frozen MCP specification**

An urgent correction in the month before a Model Context Protocol (MCP) release needs no new SEP proposal, no SEP sponsor, and no presentation at a meeting. It travels as an ordinary pull request, with a write-up of the defect that qualifies it, the reason it cannot wait, the smallest fix proposed, and the impact on SDKs and release artifacts. A recorded vote on that pull request goes to all Core Maintainers. The person who coordinates this hard-freeze exception and opens the vote is the primary release manager, per SEP-3398, accepted 2026-10-14.